A `convex.json` file at the repository root, a `convex/` directory, or `convex` in the dependencies marks a Convex project. Using `useQuery`, `useMutation` or `useAction` from `convex/react` points to reactive UI, `convex/react-native` to a mobile app, and `@convex-dev/agent` to AI, chat or agent features. Convex is a backend platform combining a reactive database with server functions, auth, storage and scheduling. On seeing these signs, the Claude Code Setup plugin's claude-automation-recommender skill recommends Convex MCP, a Model Context Protocol server.